**How to build a read-only research worker and roster it (Claude Managed Agents, Python, beta)**

In a Managed Agents multiagent session, a lead agent delegates to the agents on its roster. These steps add a low-cost, read-only worker to that roster.

**1. Restrict the tools.** Turn everything in `agent_toolset_20260401` off through `default_config`, then switch on the named tools in `configs`. Enabling `read`, `glob`, `grep`, `web_fetch` and `web_search` produces a researcher that can look at files and the web and nothing more.

**2. Write the briefing note.** The `description` should state what the worker is and what kind of task to give it.

**3. Create the worker before the lead.** The roster refers to the worker by its agent ID string, which exists only after creation.

```python
worker = client.beta.agents.create(
    name="Web researcher",
    description="Fast, low-cost, read-only researcher. Give it one well-scoped question; it searches, reads, and reports findings with sources.",
    model="claude-haiku-5-5",
    system="Answer exactly the question you are given. Search and read as much as you need, then report concise findings with a source URL or file path for every claim.",
    tools=[{
        "type": "agent_toolset_20260401",
        "default_config": {"enabled": False, "permission_policy": {"type": "auto"}},
        "configs": [{"name": n, "enabled": True} for n in ("read", "glob", "grep", "web_fetch", "web_search")],
    }],
)
```

**4. Make the lead a coordinator.** Pass a `multiagent` argument when calling `client.beta.agents.create` for the lead. The block has `"type": "multiagent_20261001"` and two separate sub-blocks: `subagents`, for delegated threads, and `workflows`, for workflow runs that handle work with many pieces. Each is set to `"type": "enabled"`.

**5. List the worker beside `self`.** The `self` entry lets the lead spawn copies of itself:

```python
multiagent={"type": "multiagent_20261001",
            "subagents": {"type": "enabled", "predefined_agents": [worker.id, {"type": "self"}],
                          "inline_agents": {"type": "disabled"}},
            "workflows": {"type": "enabled", "predefined_agents": [worker.id],
                          "inline_agents": {"type": "disabled"}}},
```